# Questions from finance and legal teams about Enterprise Frontier Safeguards

**What is its release status, and which terms apply?**
Enterprise Frontier Safeguards (EFS), set up for Claude Platform in the Claude Console, is in beta. An organization uses it under its agreement with Anthropic, such as the Commercial Terms of Service, the Service Specific Terms and the Internal use only terms.

**What does Anthropic charge for it?**
Anthropic charges nothing for EFS. The costs show up on the cloud provider's bill for the customer's storage bucket and keys. That bill covers storage, reads, writes, key operations and network transfer where it applies.

**Why might network transfer costs vary?**
Anthropic accesses the bucket from its own regions, for both reading and writing, and that can affect what the customer pays for transfer.

**Does signing a Business Associate Agreement (BAA) affect where EFS is offered?**
It does. With a BAA, EFS isn't currently available on Amazon Bedrock or on Claude Models on Google Cloud (Google managed). A BAA with Anthropic is also the prerequisite for HIPAA readiness. A company that already runs EFS on one of those two platforms should check with its Anthropic account team before it turns HIPAA readiness on.

**Can we retract a confirmation that an organization doesn't process protected health information (PHI)?**
Anthropic stores that confirmation as a no-PHI record, and an organization can't delete it alone. Only Anthropic support can remove it. Doing so carries operational risk, because the organization can lose EFS access and its API requests can start to fail.